`kid` is the header field that names the key Anthropic used to sign an ID token in Sign in with Claude, which is in beta. It sits alongside `alg`, the field that names the signing algorithm, either ES256 or RS256. Both are read during signature checks: `alg` tells an app whether its library expects the right algorithm, and `kid` together with `alg` picks out the matching key from the set published at the discovery document's `jwks_uri`.